**Even a one-line request is refused**

To speed up a bus-depot shift-swap assistant, an engineer tries having the server remember the chat. The first request returns a 400. She removes tools, caching, and the system prompt until only "Hello" remains, and the error persists, listing `inference_hooks`.

Nothing in the request body is at fault. Message threads (Claude API beta, header `message-threads-2026-08-12`) aren't supported for organizations with certain settings, and her organization has Inference hooks turned on. The `thread_unsupported_request` error reports this as `inference_hooks` in `error.details.unsupported`. HIPAA readiness is the other organization setting with this effect, and it appears there as `hipaa`. With either one enabled, leave out the `thread` parameter and send the full conversation on each Messages API request.